An oversight office asks an agency's security officer for figures on how much the agency's AI tool has been used. He wants to know what an export of those figures would actually contain before he sends it along.

Usage exports from Claude for Government contain metering data only. Anthropic's stated reason is that agencies can then answer ATO (authorization to operate) and IG (inspector general) requests without moving sensitive material. He can answer the usage request with such an export. For the authorization work itself, security teams and authorizing officials also get documentation that supports the agency ATO process, along with tamper-evident audit logs. Anthropic described these capabilities on July 7, 2026, when it made Claude Code and Claude Cowork available in public beta in Claude for Government Desktop.